Before a standup, a product manager at a subscription app wants to know whether this week's signups are ahead of or behind last month's. She also wants to be sure the number is right before repeating it to her team. Claude Dashboards, Anthropic's beta product for building dashboards from connected company data, works well for quick, exploratory questions of this kind. Once Claude has built the chart, she can check its basis in two ways: clicking any number shows the query that produced it, and she can also ask Claude to explain that query. Freshness is visible as well, since every chart displays when its data was last refreshed. She can therefore confirm how the figure was computed and how recent it is before the meeting starts.